A request such as "ask todd to do the PSR for oracle" is written in workplace shorthand. One Claude marketplace listing uses it as an illustration, claiming that Claude can tell exactly who, what, and which deal the user means. Claude is taught this shorthand by a memory system with two tiers, which is part of the Productivity plugin.